A sports league's developer bumps the version number in the root skill file of his fixture-planning plugin and uploads it. The plugin still shows the old number, while the license that he added in the same edit appears correctly.

The cause is precedence. In the Plugins API for Claude Enterprise organizations, a top-level `SKILL.md` supplies manifest values when its frontmatter declares plugin components under a manifest key such as `commands`:

| Frontmatter | Manifest value |
| --- | --- |
| `name` | `displayName`, cut to its first 64 characters |
| `description` | `description`, cut to its first 500 characters |
| `version` | `version` |
| `license` | `license` |

Any of these that `.claude-plugin/plugin.json` already sets keeps the `plugin.json` value. His `plugin.json` had a `version` and no `license`, which explains both results. He should update `version` in `plugin.json`, or remove it there so that the frontmatter's value is used.